Every time someone on Dmitri's logistics team adds a weather function for Claude, the approval list needs another line, and twice it has been forgotten. He wants everything on that one server approved together.

The Claude Agent SDK offers two ways to fill `allowedTools` (`allowed_tools` in Python), the option that pre-approves tool calls, when an MCP server has more than one custom tool. For a server registered under the key `weather` in `mcpServers`, each tool can be listed individually, as in this TypeScript option:

```typescript
allowedTools: [
  "mcp__weather__get_temperature",
  "mcp__weather__get_precipitation_chance"
]
```

A wildcard can stand in for the list:

```typescript
allowedTools: ["mcp__weather__*"]
```

The wildcard covers every tool the server exposes, which matches what Dmitri wants. A team that means to pre-approve only some of a server's tools should name those tools one by one, using the pattern `mcp__{server_name}__{tool_name}`.